A vendor is building an e-discovery tool that ingests Claude chats, files, projects, and session transcripts alongside event logs. Its developer enabled the Compliance API on a standalone Claude Console test organization, and his Admin API key reaches the event log but none of the content.

That setup tests only the Activity Feed, the record of who did what and when. Exercising every Compliance API endpoint takes a Claude Enterprise sandbox organization linked to a Claude Console organization under the same parent.

The pairing lets him test both key types. An Admin API key, created in Claude Console, queries the Activity Feed. A Compliance Access Key, created in claude.ai by the primary owner or an organization owner, calls the chat, file, project, and session endpoints. Test organizations follow the same enablement process as production organizations, so the setup he rehearses matches the production one.